Access worked from your apartment yesterday, and today it's blocked although nobody edited any settings. A likely cause is that your address changed, which can often happen without notice on home and mobile connections. The entry added for the earlier address doesn't cover the new one, so requests are denied by the IP allowlist, the beta feature that restricts a Claude Platform or Claude Enterprise organization to trusted IP ranges.